**Should the `default` case in my Claude stream handler throw?**

*Code review argument. I like exhaustive switches: `message_start`, `content_block_start`, `content_block_delta`, `content_block_stop`, `message_delta`, `message_stop`, `ping`, `error`, and anything else is a bug, so we crash. My colleague disagrees.*

Your colleague is right. Under the Claude API versioning policy, new event types may be added to Messages streams, and code that consumes a stream should handle unknown event types gracefully. An event name you haven't seen before is therefore something to expect, and it doesn't indicate a malformed response.

Keep the cases for the events you use, and let the fallback branch pass over the unrecognized event and carry on reading, perhaps with a log line. A handler that throws there would break on a valid response as soon as the API starts sending a new event type.